**What comes back after a successful role change**

After the Claude API changes a service account's role in a workspace, it answers with HTTP 200 and a JSON object describing the membership. In the example response, that object contains `workspace_id`, `service_account_id`, `workspace_role`, `created_by_actor_id`, a boolean named `implicit`, and a `type` field set to `"service_account_workspace_member"`. This return value of the Update Service Account Workspace Member endpoint is called a `ServiceAccountWorkspaceMember` object.